Greg builds internal tools on a Windows laptop. A colleague told him to save his own Claude Code instructions for documentation formatting "under tilde, in the dot-claude folder." Greg opens File Explorer and is not sure which folder that means on his machine.

The colleague was describing personal skills in Claude Code. A skill is a folder containing a `SKILL.md` file of instructions, and personal skills are the ones that follow a user across every project. Their location is usually written as `~/.claude/skills`, in the home directory. On Windows, the path is:

```
C:/Users/<your-user>/.claude/skills
```

Greg replaces `<your-user>` with his own user name, so for an account called greg the folder is `C:/Users/greg/.claude/skills`. His documentation format skill goes there.